**Claude cannot see the laundromat's machines**

Customers text a laundromat's assistant to ask which dryers are free. The live status sits in the owner's own database, and the developer has been pasting a snapshot into the prompt, where it is out of date within minutes.

A custom tool on Claude Platform lets Claude ask for the status when it needs it. The developer defines the tool with three things:

- a name, such as `get_free_machines`
- a description, saying that it reports which machines are free at a branch
- an input schema, describing the input, here a branch identifier

The division of work matters. Claude asks to call the tool, but it does not run it. The developer's code runs the database query and returns the result, and Claude then has current data for its reply to the customer.